A mobile developer never uses the error-tracking server that her company pushes to every Claude Code install, and she would like it gone from her sessions. It comes from `managed-mcp.json`, the administrator-deployed file of MCP servers, which sits in a system path that takes administrator privileges to write.

She doesn't need to edit that file. A matching entry in `deniedMcpServers`, Claude Code's MCP denylist, keeps a `managed-mcp.json` server from loading, and the entry works in either managed settings or user settings. She can add it to her own user settings, or an administrator can add it to managed settings.

Leaving a server off the allowlist is usually not a way to block it. Servers in `managed-mcp.json` need an `allowedMcpServers` entry only if they use `${VAR}` expansion outside `env`. On v2.1.305 and later, the other servers in the file load without being allowlisted.